An engineer at a construction-scheduling vendor is drawing up a contact list for next month's signing key replacement. She listed the owners of the MCP gateways, but her deployment also deals with two authorization servers that are missing from the list.

If a self-hosted Claude Managed Agents server uses workload authorization grants, the set of receivers is wider than the MCP servers and gateways. In a planned change or a leak of the agent identity signing key, each authorization server counts as a receiver, a party that needs your current public keys. The client registration for each `client_id` setting counts as one too.

She adds both authorization servers and every such client registration to the plan, and sends each authorization server's administrator every key set that she publishes. For the planned change, her servers sign with the new key only after all of these receivers have it.